An evaluation harness for a legal citation checker will run the same multi-lookup task on many Claude models. Its maintainer needs to know which ones can reason between lookups, so that the comparison is fair.

Interleaved thinking, Claude's thinking between tool calls, is supported on these model IDs:

- `claude-fable-5-2`, `claude-fable-5-1`, `claude-fable-5`
- `claude-mythos-5-2`, `claude-mythos-5-1`, `claude-mythos-5`, `claude-mythos-preview`
- `claude-opus-5-6`, `claude-opus-5-5`, `claude-opus-5`, `claude-opus-4-8`, `claude-opus-4-7`, `claude-opus-4-6`
- `claude-sonnet-5-6`, `claude-sonnet-5-5`, `claude-sonnet-5`, `claude-sonnet-4-6`
- `claude-haiku-5-5`
- `claude-haiku-4-5-20251001`, `claude-opus-4-5-20251101`

The last line needs separate handling in the harness. Claude Haiku 4.5 and Claude Opus 4.5 interleave only with extended thinking, which is deprecated, together with the interleaved thinking beta. On the Messages API, the feature is otherwise on by default as part of adaptive thinking.